**Which key does the reporting script need?**

Mei is a business intelligence developer at a manufacturer on the Enterprise plan. She has been asked to pull the company's plugin install and invocation counts for Claude Code and Cowork into a weekly report. Her script is nearly finished, but she doesn't know which credential to use or whom to ask for it.

The counts come from the Analytics API, available on the Enterprise plan:

```text
GET /v1/organizations/analytics/plugins
```

A request to this endpoint is authenticated with an API key that has the `read:analytics` scope. A Primary Owner creates that key, so Mei asks her organization's Primary Owner for one with that scope. With the key, her script receives per-plugin, per-day counts from Anthropic's records, and no OpenTelemetry exporter has to be configured.